**What a blocked model switch looks like**

The session stays on its current model, and Claude Code reports a block along with the hook's own stderr message as the reason. Seeing that outcome confirms that a model-blocking hook is working. To trigger it, start from a session using some other model and ask for the forbidden one:

```
/model claude-opus-4-6
```

The report attributes the refusal to a PreModelSwitch hook, the event that runs before requested switches in v2.1.251 or later.